**Cost and time of `audio_urls` versus TTS and lipsync**

The `audio_urls` approach, in which Seedance 2.0 R2V (reference-to-video) matches a reference voice natively, costs roughly N times one R2V generation for N segments, with no extra orchestration. The QuickDesign skill's voice-continuity reference puts its wall time at about 6-8 minutes. By the same reference's figures, a pipeline of voice clone, text-to-speech and lipsync costs about 2x as much, wastes about 330 credits per video, and takes about 12-15 minutes.